An operations administrator, Greta, looks after several deployed Model Context Protocol (MCP) servers. She hears that the request types in the specification were reorganized and starts drafting a maintenance window to upgrade every server and client.

For SEP-1319, the MCP proposal created on 2025-08-08, no such window is needed. It refactors the specification document by moving request payloads into named schemas like `CallToolRequestParams`, and it deliberately leaves the on-the-wire format alone. The JSON payloads are identical before and after, so the change is fully backward-compatible: a client or server that complied with the old structure still complies and needs no edits. Those mainly affected are developers who read the specification and tools that parse it to generate code or documentation. This holds for SEP-1319 itself; later protocol changes are not reflected in it, so Greta should check the current specification's changelog for those.